*Applied and measured* marks a change in a Claude API cost-optimization report (`/claude-api cost-optimize`) whose measurement runs the user approved. Such a change is reported as expected versus measured cost per task, with a statement of whether the pass rate held. Changes without approved runs, and tradeoff levers that still need an eval, remain proposals; what they carry is their expected savings and their published quality cost.